A deputy general counsel at a property management company is puzzled that a setup interview stopped to question a deadline she gave. She expected a form to accept whatever she typed and asks why it bothers checking at this stage.

The cold-start-interview skill in Anthropic's regulatory-legal plugin (claude-for-legal repository) gives its reason directly. The interview writes the user's answers into the plugin's CLAUDE.md configuration file, and a wrong fact written there propagates into every future output. The plugin's digests, diffs and gap reports all read from that file, so a mistaken deadline would carry into each of them. For that reason the skill has Claude verify legal facts it can sanity-check before they are written, and it calls catching such an error during setup "one of the highest-leverage moments in the product."